**Troubleshooting: a workbook shows errors or a number that looks wrong**

**Symptom.** An Excel model displays `#REF!` errors, reports a circular reference, or contains an outlier. The data may have been pulled into the model earlier by Claude Cowork, which builds deliverables from many sources.

**Where to fix it.** Use Claude inside Microsoft 365, the add-in that works on the workbook you have open. It is the better choice over Cowork whenever you are working in the Office files themselves, editing in place. A model that started in Cowork needs no special treatment. The two surfaces hand off cleanly on the same file, and opening a Cowork-built model in Excel to investigate an outlier with Claude is a normal pattern.

**What to ask for.**

- *Broken references:* Claude in Excel debugs `#REF!` errors and circular references, and it writes formulas.
- *A suspicious value:* ask Claude to analyze the data and cite back to the specific cells involved.
- *An uncertain assumption:* Claude can run scenario tests without breaking the model.
- *A sheet that needs rebuilding:* Claude can build a sheet from a template.

**Once the workbook is sound.** Claude can continue with the analysis in the same file. A strong request names the inputs, the comparison and the destination:

> Pull the actuals from the Q3 sheet, compare them to the Q3 plan in the same workbook, and write the variance commentary in column F next to each line item.

Here, variance commentary means a written note on the gap between actual and planned figures for each line.